Support agents at a meal-kit company follow a help article that states which release of the refunds plugin they are using. The developer refreshes that line whenever a new release is uploaded, yet it went stale after an engineer switched agents back to an earlier release.

Uploading a version and serving a version are separate actions in the Plugins API for Claude Enterprise organizations. The served version is the one members get, and `POST /v1/organizations/plugins/{plugin_id}` chooses it, either rolling back or promoting. When it changes, the Compliance API Activity Feed emits `claude_plugin_served_version_updated`.

The article updater should listen for that event and then read the plugin with `GET /v1/organizations/plugins/{plugin_id}`. The events `claude_plugin_version_created` and `claude_plugin_updated` report stored and uploaded versions. A request that changes no field or setting records nothing.